Some of the quality warnings in a dataset profile can turn out to be harmless, because they come from heuristic checks. Each one still merits a brief inspection before it is dismissed. Anthropic attaches this caveat to the quality flags produced by `/explore-data`, the skill in its Data Analyst plugin that examines a table or file for shape, quality and patterns ahead of analysis.